**I'm new to this. What will I be able to do after the Claude Academy lesson "AI roles as Delegation outcomes"?**

That lesson, number 7 in the course "AI Fluency for Creative Work", has three goals. First, you learn to tell apart five common outcomes of a Delegation decision, which are No AI, Consultant, Tool Builder, Co-Creator and Medium. Second, you learn to decide more intentionally whether AI-generated material shows up in the final work your audience encounters. Third, you map your own AI touchpoints, meaning the places where AI shows up in your practice, to the roles those touchpoints occupy.